**The accuracy limitation and the counting limitation**

The accuracy limitation of Claude vision names three kinds of image that can lead to hallucinations or mistakes: low-quality images, rotated images, and very small images under 200 pixels. The counting limitation says that Claude can supply an approximate number of objects in a picture but may not be precisely right, especially when the objects are small and numerous. Both apply to image understanding across Claude models, Claude Opus 5.6 among them.